`invalid_request_error`, sent with status 400, is the type shared by nine thinking errors on the Claude API. Six concern thinking blocks: modified blocks, an invalid signature, a missing signature, a block in a `user` message, `cache_control` on a block, and a request whose final assistant block is thinking. Three concern settings: adaptive thinking on a model that doesn't support it, `budget_tokens` sent with adaptive thinking, and a `display` value the API doesn't accept.